# Briefing: Technical Checks in the seo-ai-visibility Audit

**Purpose.** This briefing sets out the nine technical checks in the audit checklist of the seo-ai-visibility skill, part of Anthropic's Small Business plugin, and how the resulting repair work is sized.

**Access for crawlers.** The rules in robots.txt must not contain a blanket disallow that accidentally blocks search or AI crawlers. A sitemap has to exist, be current, list real URLs and be referenced in robots.txt. The raw HTML response must already hold the main content, so that it renders without JavaScript. Every page needs one canonical tag, the tag naming its preferred URL, and that tag should point to the page itself except where consolidation is deliberate.

**Delivery and quality.** HTTPS has to cover the whole site with no mixed content. The layout must be readable and tappable at phone width. Main content should become visible in a couple of seconds on a normal connection. Neither the main navigation nor what the checklist calls money pages may have broken links. Duplicate content fails, and the example given is the same paragraph on ten location pages with the town swapped.

**Sizing the work.** Each finding gets an effort rating. A change to one file or one field that takes under an hour is small. A page rewrite or a batch of edits is medium. Structural work, meaning new pages, a template change or a developer, is large.

**Priority.** Two technical fixes lead the order that the checklist says holds for most small sites. Unblocking accidentally disallowed crawlers comes first, rated high impact and small effort. Fixing content that only renders in JavaScript comes second, rated high impact with effort that varies.